The server that will relay Claude Code's requests is running, and a systems administrator at a robotics firm now has to get its address and a login onto eighty laptops. Her first thought is a long email with copy-and-paste instructions.

For an LLM gateway, the service between Claude Code and the model provider, administrators distribute two things: the base URL and a gateway credential. They go out through a managed settings file and the organization's secrets tooling. `ANTHROPIC_BASE_URL` is the variable that points Claude Code at the gateway, and it can sit in the file's `env` block:

```json
{
  "env": {
    "ANTHROPIC_BASE_URL": "https://gateway.example.com"
  }
}
```

If the firm has no settings distribution in place, developers set the variables themselves. In both cases each developer should then check for the configuration in Claude Code, so distribution problems surface before they depend on the gateway.